A furniture retailer's technical lead is filling in a dependency sheet for an assembly-instructions agent whose tools will run on the company's own servers. Two columns are still blank: release stage and where the service is offered.

The product is Claude Managed Agents, using a `self_hosted` environment. Such environments are served by prebuilt workers, such as the `ant` CLI commands `ant beta:worker poll` and `ant beta:worker run`, so the retailer doesn't have to write its own.

For release stage, the entry is beta, and the beta header is `managed-agents-2026-04-01`. For availability, there are two supported platforms: the Claude API and Claude Platform on AWS. The status is beta on both, so choosing one platform over the other doesn't change the release stage.